Rosa runs a small logistics team that lives in Slack. Whenever she wants Claude's help, she copies a thread into a browser tab, explains the background again, and pastes the answer back. She wants something that already knows what her channel has been discussing and can carry a task forward.

Claude Tag fits this need. It is a way to work with Claude inside Slack, available in beta on the Team and Enterprise plans. Rosa tags @Claude into a conversation, and Claude takes on the real work with her organization's tools and the shared context around the thread. It works under its own identity, and it builds context by remembering relevant information from the channels it belongs to, which cuts down the re-explaining. Claude can also follow up without being prompted.